**Matching a Claude Tag channel's needs to environment settings**

A Slack channel needs a database client ready before Claude begins: that goes in a Bash setup script, which installs it to disk ahead of time. The channel's sessions must all know a deployment target or feature flag: those go in environment variables, written as `KEY=value` pairs with one on each line.

```
DEPLOY_TARGET=staging
NEW_CHECKOUT=on
```

Claude has to reach the web without any credential: that is the network access level. All three are fields of a Claude Tag environment.